# Chat, video, scheduled callback and ZVA compared in the Zoom Contact Center Android SDK

The Android reference map in the Zoom plugin's contact-center skill (partner-built folder of the GitHub repository anthropics/knowledge-work-plugins) lists names from the Zoom Contact Center Android SDK by kind. Regrouping those names by the service word inside them shows how much the map lists for each service.

| Service word | Core type | Listener type | Factory method | Engagement control |
|---|---|---|---|---|
| Chat | `ZoomCCChatService` | `ZoomCCChatListener` | `getZoomCCChatService()` | `endChat()` |
| Video | `ZoomCCVideoService` | `ZoomCCVideoListener` | `getZoomCCVideoService()` | `endVideo()` |
| Scheduled callback | `ZoomCCScheduledCallbackService` | none listed | `getZoomCCScheduledCallbackService()` | none listed |
| ZVA | none listed | none listed | `getZoomCCZVAService()` | none listed |

Chat and video have an entry in every column. Scheduled callback appears as a core type and as a service factory method. ZVA turns up only among the factory methods. The empty cells describe what the map lists under matching names, and they are not a statement about the whole SDK.

Several entries name no particular service. Among the core types, these are `ZoomCCInterface`, `ZoomCCItem`, `ZoomCCContext` and `ZoomCCService`, which bring the core list to seven together with the three in the table. The third listener type, `ZoomCCServiceListener`, also has a general name. For release, the map gives one method, `releaseZoomCCService(key)`, under a heading separate from the engagement control pair of `endChat()` and `endVideo()`.